`tunnel_token_minted`, `tunnel_token_revoked`, and `tunnel_archived` are Compliance API activities for Claude Enterprise MCP tunnels. The first means a token was created and the second means a token was revoked. Both apply to either kind of tunnel token, a connect token or a setup token. The third means a tunnel was archived. An organization with the Compliance API turned on should alert on all three.